A shared spreadsheet at a crossword puzzle app asks engineers to note where they run Claude Code, so the tooling maintainer knows which setups to test the team's shell scripts against. Half the cells are blank.

The Claude Code Analytics API already captures this. Each daily record from `/v1/organizations/usage_report/claude_code` includes `terminal_type`, the terminal or environment in which Claude Code was used:

```json
"terminal_type": "vscode"
```

Example values are `vscode`, `iTerm.app` and `tmux`. They are examples rather than a full list, so the maintainer's code should tolerate other strings. Grouping records by `terminal_type` and summing `core_metrics.num_sessions` ranks the environments for that day. One engineer who used two environments gets a record for each. The endpoint needs Admin API credentials and covers only usage authenticated against the company's Claude Console organization.